To send a POST request to the `/v1/messages` endpoint from Python and get a `Message` back, use the Messages resource of the Anthropic Python SDK. Keyword arguments carry the request's parameters, so a dictionary of them can be unpacked straight into the call. The method that does this is `create`, reached through the SDK client as `client.messages.create`.

```python
result = client.messages.create(**params)  # POST /v1/messages, returns Message
```